**Pre-deployment checklist for MCP Tunnels on Docker Compose**

Use this list before running the Docker Compose deployment of MCP Tunnels, the private beta that lets Claude reach MCP servers in your private network without inbound ports. The reference `docker-compose.yaml` has three services: `setup` for one-time provisioning, `cloudflared` for Cloudflare's tunnel agent, and `mcp-gateway` for routing to your servers.

1. **The directories exist.** Run `mkdir -p mcp-gateway/{config,tunnel-data}` and then `cd mcp-gateway`.
2. **The data directory has the right owner.** Run `sudo chown 65532:65532 tunnel-data`. The container runs as UID 65532, and this ownership is what lets it write to the bind-mounted directory.
3. **The gateway can only read that data.** The `mcp-gateway` service mounts `./tunnel-data` at `/data` with `:ro`, and its config, `./config/mcp-gateway.yaml`, is likewise read-only at `/etc/mcp-gateway/config.yaml`. The `setup` service mounts `./tunnel-data:/data` without `:ro`, since it writes its outputs there.
4. **Every service runs as non-root.** Each of the three sets `user: "65532:65532"`.
5. **Filesystems and privileges are locked down.** Confirm `read_only: true`, `no-new-privileges:true` under `security_opt`, and `ALL` under `cap_drop` on all three.
6. **Images are pinned.** Each `image:` line ends in an `@sha256:` digest. Both `setup` and `mcp-gateway` use `us-docker.pkg.dev/anthropic-public-registry/images/mcp-gateway`.
7. **Restart policy matches the service's role.** The long-running `cloudflared` and `mcp-gateway` services have `restart: unless-stopped`, and `setup` has none.

These settings come from a reference deployment that you are responsible for adapting to your organization's security requirements.